# Code review: allowing staging deploys in Claude Code auto mode

A developer uses Claude Code in auto mode, where a classifier evaluates tool calls in place of routine permission prompts. Their staging deploy was blocked, so they drafted this change to `~/.claude/settings.json`, the usual place for settings that the classifier reads:

```json
{
  "autoMode": {
    "allow": [
      "Deploying my-app to staging is allowed"
    ]
  }
}
```

**Comment 1: the mechanism fits.** An `autoMode.allow` entry describes a routine action that you want allowed from now on, which is the goal here.

**Comment 2: `"$defaults"` is missing.** Include it in the `allow` list to keep the built-in rules:

```json
{
  "autoMode": {
    "allow": [
      "$defaults",
      "Deploying my-app to staging is allowed"
    ]
  }
}
```

**Comment 3: the entry is not redundant.** The developer asked whether it could be dropped, because the project's `CLAUDE.md` already permits staging deploys. Keep it. The classifier might not treat `CLAUDE.md` or auto memory as your approval, so the entry is needed even when those files allow the action.

**Comment 4: this is separate from permission rules.** The allow, ask, and deny rules under `permissions` apply before the classifier runs. If the developer's settings contain a `permissions.ask` rule such as `Bash(git push *)`, it is evaluated first, and by default a prompt appears for commands that begin with `git push`.

**Comment 5: finish with a retry.** After saving the entry, ask Claude to try the deploy again so that the classifier re-evaluates the call.